The "If the CA was revoked" procedure is what an Owner asks the engineer to follow when a Claude Enterprise MCP tunnel leak check turns up no unknown certificate or token but shows that your certificate authority (CA) was revoked. Calls fail until the CA is replaced. When the leaked credential was a connect token, new connect tokens must be deployed before the engineer starts that procedure.